Devon, a help-desk technician at a hospital supplier, pushed a new Claude Desktop version at midday. Auto-updates are blocked there with the managed-configuration key `disableAutoUpdates`, and many people had the app open. He wonders whether he must email everyone to restart.

When a newer version is installed while Claude is open, the app shows a restart notice in the sidebar. To have Claude restart by itself if nobody does, Devon can turn on `installedUpdateEnforcementEnabled` (since version 3.6556.1).

Windows has two caveats. The notice covers installs from the MSIX package only, not the Microsoft Store version or the .exe installer, so users on those installs see no notice. The switch to the newer version may also end the tasks of other users signed in on that device, which matters on the shared machines in Devon's warehouse office.